A data engineer on GKE adds `volumeClaimTemplates` to the SandboxTemplate so that his agents get a 50 GiB working disk. New sandboxes still arrive with 10 GiB.

On the direct path (`-claim-mode direct`, where the Sandbox is created without a SandboxClaim), `cma-dispatcher` copies no `volumeClaimTemplates` from the template, at `v1alpha1` or at `v1beta1`. The GKE add-on's `v1alpha1` SandboxTemplate schema stores none. The Sandbox schema does store them, so the dispatcher, which provisions one sandbox per CMA session, writes its own `workspace` claim onto each Sandbox.

Two flags control that claim. `-workspace-claim-size` sets its size, which defaults to 10 GiB, and `-workspace-storage-class` picks the StorageClass, with the cluster default used otherwise. He should raise the size flag. One exception exists: a template that defines its own `workspace` volume keeps that volume.